More users per connector, more unclassified calls, and fewer reads and writes, all starting December 14, 2026, can describe an organization whose behavior never changed. The pattern can appear where Cowork sessions run in Anthropic-managed cloud environments. Before that date most connector use in such sessions is left out and stays unrestated, and from that date some calls shift into the unclassified category. In Claude Enterprise Analytics API connector usage, the fields that can go up are `distinct_user_count` and `unclassified_call_count`, and those that can go down are `read_call_count` and `write_call_count`. Avoid comparing totals across the date.